**`subject_prefix`: dangerous and safe values for Kubernetes**

`subject_prefix` in a Workload Identity Federation (WIF) rule is matched against the `sub` claim of a pod's token. Set to `system:serviceaccount:*`, it matches every service account in the cluster, and any pod can then obtain a federated Anthropic token. The safe form spells out the whole subject, `system:serviceaccount:<namespace>:<name>`, with no `*` at the end:

```json
"subject_prefix": "system:serviceaccount:inference:inference-worker"
```

This value fixes the namespace as `inference` and the service-account name as `inference-worker`.